**Checking what Claude runs in a different Slack channel**

To see which recurring jobs, or routines, Claude Tag has set up in some other Slack channel, identify that channel in the listing command. Either its ID or a channel mention will do. A common slip is typing the name by hand: a typed name on its own isn't accepted, so select the channel from Slack's autocomplete and let it land as a real mention. The command that takes this argument is `!scheduled`:

```text
@Claude !scheduled #other-channel
```